**Sequence for a brand-new workspace and a restricted CMEK key**

Getting a not-yet-existing Claude workspace onto an AWS KMS customer-managed encryption key (CMEK) that allows only named workspaces takes four moves:

1. Create the workspace with no key attached.
2. Copy its compartment ID.
3. Add that ID to the key policy's workspace condition.
4. Attach the key to the workspace.

Leaving the key off at creation is what lets the compartment ID reach the policy ahead of the attachment.